A garden center chain's developer has one afternoon free and two tickets about Claude Enterprise. The first asks for spending per claude.ai project to paste into a board slide. The second asks to stop seasonal staff from overspending.

Neither ticket calls for the Usage and Cost Analytics API's beta reports by project and project tag. For the slide, the spend by project or tag page in claude.ai, at claude.ai/admin-settings/usage/projects, gives totals or a CSV file without any code. Its limit is that it covers only the periods that the page offers.

For the second ticket, the right tool is the Spend Limits API, which sets a spend limit on each member. The API reports become worth building when the chain wants per-project usage and cost loaded into its own systems.